"Do I have to build the place where the agent's shell commands run before I can try anything?" A developer on a garden-centre stock forecaster has just installed her agent server and assumes so. In self-hosted Claude Managed Agents, every session needs an environment, and built-in tools such as `bash` run on a worker serving it. The install has already made one. The quickstart stack creates an environment called `compose-sandbox`; the Helm charts create one called `default`.

A session takes the ID rather than the name. In a terminal where `ANTHROPIC_BASE_URL` and `ANTHROPIC_API_KEY` point at the server, this prints both for every environment:

```bash
ant beta:environments list
```

If she later runs workers of her own, the environment ID to use is the one that the admin CLI printed during that setup.